A question that asks for a particular fact, such as a founder or a date, calls for targeted retrieval from one document. The Claude Cookbook's LlamaIndex multi-document agents notebook (Python, March 2, 2024, configured with `claude-opus-5-5`) shows this with a question about Houston's founding. The top-level engine handed it to the Houston `ReActAgent`, one of five per-city agents. Of the two tools that agent holds, it passed over `summary_tool` and logged `Action: vector_tool`, the tool described as useful for retrieving specific context.

```python
# should use Houston agent -> vector tool
response = query_engine.query("Who and when was Houston founded?")
```